**Q: My Ed25519 signing key is in Google KMS. Where do I get the value for the MCP Registry DNS record?**

Let the `mcp-publisher` CLI show it. With Application Default Credentials enabled through `gcloud auth application-default login`, attempt a login against the key, with the variables set to your domain, project, keyring and key name:

```bash
mcp-publisher login dns google-kms --domain="${MY_DOMAIN}" --resource="projects/${MY_PROJECT}/locations/global/keyRings/${MY_KEYRING}/cryptoKeys/${MY_KEY_NAME}/cryptoKeyVersions/1"
```

This first attempt shows the public key as an "Expected proof record":

```text
${MY_DOMAIN}. IN TXT "v=MCPv1; k=ed25519; p=${PUBLIC_KEY}"
```

Copy that record and add it on your domain apex, not under a selector, through your DNS provider's control panel. Propagation may take several minutes, after which the same command logs you in to the official MCP Registry, which is currently in preview.